**Fast model writes fine but plans badly. Options?**

*Our refactoring bot uses a quick, inexpensive Claude model. The code it writes is acceptable, but it often picks the wrong overall approach. Paying for a top model on every token feels wasteful.*

The Claude API's advisor tool, a server-side tool in beta, fits this case. It pairs two models in one request. Your fast, lower-cost model stays on as the executor and generates most of the tokens. A higher-intelligence model acts as the advisor, which the executor consults for planning and strategic guidance partway through generation. You name the executor in the request's top-level `model` and the advisor inside a tool entry of type `advisor_20260301`. The advisor must be at least as capable as the executor, or the API returns `400 invalid_request_error`.